A single endpoint for Claude Managed Agents webhooks may need to fetch a session that has gone idle and also alert on-call staff when a vault credential fails to refresh. The first task passes `data.session_id` to the beta method `client.beta.sessions.retrieve()`, while the second uses `data.vault_credential_id`. The handler tells the cases apart by the verified event's `event.data.type`, as in this Python code, where `alert_oncall` and `notify_user` are application functions:

```python
data = event.data
match data.type:
    case "vault_credential.refresh_failed":
        alert_oncall(data.vault_credential_id)
    case "session.status_idled":
        session = client.beta.sessions.retrieve(data.session_id)
        notify_user(session)
```